A technical editor who navigates by keyboard wants to look at earlier versions of a manual in Claude Docs. The doc is open beside her conversation with Claude. Version history appears on top of the text, and pressing Tab from the doc's toolbar never gets her into it.

She has run into a current limitation tied to the width of the artifact panel, the area where the doc is displayed. When that panel is too narrow to show version history beside the text, Claude Docs opens version history over the text, and Tab from the doc's toolbar doesn't reach it yet.

The panel is usually narrow when it sits beside a conversation, which matches her setup. The limitation applies only when the panel lacks room to place version history next to the text.